A homework-help app has a "file this conversation away" button that students press right after the agent answers. Occasionally it throws a 400, and the developer has patched it with a fixed delay.

Polling is the fitting approach on Claude Managed Agents. The event stream emits `session.status_idle` slightly before the queryable status changes, so an immediate archive or delete can be refused. This TypeScript (beta namespace) checks up to 10 times, 200 ms apart:

```ts
let s
for (let i = 0; i < 10; i++) {
  s = await client.beta.sessions.retrieve(session.id)
  if (s.status !== 'running') break
  await new Promise(r => setTimeout(r, 200))
}
if (s?.status !== 'running') {
  await client.beta.sessions.archive(session.id)
}
```

If the session is still running after about 2 seconds, the app should skip the archive and let it settle or escalate. While a workflow run is open, this status check is insufficient, and the runs should end first.